A birdwatching app shows members a monthly allowance of live sighting lookups. Its home-made meter adds one unit for every link that comes back and one for every failed attempt, and the totals don't match the Claude bill.

Both rules differ from how the web search tool on Claude Platform is counted. A search is one use no matter how many results it returns, so eight links from a single query are still one search. A search that fails with an error isn't billed at all.

The meter can recognize failures by shape. The Claude API returns a 200 response whose result block holds a single error object:

```json
{
  "type": "web_search_tool_result",
  "tool_use_id": "srvtoolu_a93jad",
  "content": {
    "type": "web_search_tool_result_error",
    "error_code": "unavailable"
  }
}
```

A search that succeeds but matches nothing looks different: its `content` is an empty list, which is not an error.